**I'm new to Tres Finance and just opened a presync report spreadsheet. What am I looking at, and which columns matter?**

A presync report shows how an organization's current ERP rules map transactions to accounts. As the TRES Finance plugin's `tres-erp-rule-suggestions` skill describes it, the XLSX file contains two sheets, named `Chart of Accounts Summary` and `raw_data`. The skill lists six key columns:

- `Is Well Configured?`
- `COA Mapping Rule`
- `Chart of Account Name`
- `Line Amount Type`
- `Debit`
- `Credit`

"COA" stands for chart of accounts. When Claude follows the skill, the downloaded file is stored at `data/<org_name>/presync.xlsx`.